Release day for a concert-ticketing FAQ bot stalls when the engineer tries to apply the winning prompt diff and finds that its paths point to a working copy that her repository does not contain.

In eval hill-climbing (changing a Claude-powered app, then re-running a fixed eval), each round saves its diff as `vN/change.patch`, and every hunk should read as an edit that applies directly to the developer's repo. Three rules produce that:

- Cut the diff against the real source paths, not a scratch copy under `.claude/hillclimb/`.
- If the loop iterates on a temporary copy, diff the original file instead.
- For a brand-new artifact with no prior version, diff against `/dev/null`.

She regenerates the patch against the bot's actual prompt file, and it applies without any path editing.